`promptfooconfig_end_to_end.yaml` is the config passed to Promptfoo when evaluating end-to-end system performance in the Retrieval Augmented Generation (RAG) cookbook of Anthropic's claude-cookbooks repository. The command is run from the cookbook's `evaluation` directory, names the config after `-c`, and gives `../data/end_to_end_results.json` as the output file after `--output`:

```
npx promptfoo@latest eval -c promptfooconfig_end_to_end.yaml --output ../data/end_to_end_results.json
```